Batch operations, Pattern 3 in the plugin-dev toolkit's tool-usage reference for Claude Code plugins, means making multiple calls with the same MCP (Model Context Protocol) tool. The instructions get the list of items to process, call the tool for each item while tracking success or failure, and finish by reporting a summary of results.

```markdown
Steps:
1. Get list of items to process
2. For each item:
   - Call mcp__plugin_api_server__update_item
   - Track success/failure
3. Report results summary
```